**Q: Is Claude Code on WinGet? If so, what's the package called, and is there a catch?**

Yes, the package is `Anthropic.ClaudeCode`. Install it with:

```powershell
winget install Anthropic.ClaudeCode
```

The catch concerns updates. A WinGet installation of Claude Code does not auto-update, so new features and security fixes reach you only when you upgrade. Run this command periodically:

```powershell
winget upgrade Anthropic.ClaudeCode
```

If you would sooner not have to remember that, consider the native install. It is the recommended method for Claude Code, and native installations update automatically in the background.